"Always ask" is a connector policy in Claude that was previously named "Needs approval". With the unified Claude experience (Chat and Cowork unified on Team plans) turned on, it affects scheduled tasks in the cloud: they may wait for approval, or they may finish without the tools set to Always ask. Scheduled tasks on a member's computer do the same once Claude Desktop is up to date, with Claude Code routines as the exception.